# Worked example: three requested parameters, two that work

An engineer using the design-space-explore skill in Anthropic's Claude for Manufacturing plugin asks for design variants across `wall_thickness`, `rib_count` and `hole_spacing`. Before generating, the skill runs its parametric check, which tests whether each parameter is *driving*, that is, whether dependent geometry follows when the value changes.

`wall_thickness` shows what a pass looks like. In a properly parametric model, moving it from 3mm to 4mm makes the features defined relative to it, such as fillets, ribs and mounting bosses, regenerate automatically. `rib_count` passes as well.

`hole_spacing` fails. It looks like a parameter in the model tree, but a sketch constraint positions the hole pattern without regard to it. Left unchecked, this kind of fault would not show up until generation was already running.

The skill tells Claude to stop before generating anything for that parameter and to state precisely which one failed and why. Its sample message reads:

> *"`hole_spacing` is set on the sketch that positions the mounting holes, but the sketch also carries a fixed 22mm dimension that isn't tied to it — changing `hole_spacing` won't move the holes. I can vary `wall_thickness` and `rib_count`, which are both genuinely driving. Do you want to fix the sketch constraint first, or proceed on the two that work?"*

If the engineer chooses to proceed, the run continues. Variants are generated for `wall_thickness` and `rib_count`, and `hole_spacing` is listed as `requested_not_driving` on the manifest. With that entry, `trade-study-report` can state that part of the requested design space was not actually explored, where otherwise it would report fewer rows with no explanation.